"Highest accuracy on our internal evals when tested against other frontier models" was the result one customer reported for Claude Opus 4.6 with dynamic filtering, Anthropic's code-based filtering of web search results. The claim, published by Anthropic in February 2026, came from Gareth Jones, Product and Research Lead at Quora. His company offers millions of users more than 200 models through one interface on Poe, one of the largest multi-model AI platforms.